The Zoom plugin's guide "Backend Automation with Server-to-Server OAuth" gives a docker-compose file for production deployment. It defines a `redis` service on the image `redis:7-alpine` and an `automation-service` that depends on it and receives the Zoom credentials and the Redis address as environment variables.

```yaml
# docker-compose.yml
version: '3.8'
services:
  redis:
    image: redis:7-alpine
    
  automation-service:
    build: .
    environment:
      - ZOOM_ACCOUNT_ID=${ZOOM_ACCOUNT_ID}
      - ZOOM_CLIENT_ID=${ZOOM_CLIENT_ID}
      - ZOOM_CLIENT_SECRET=${ZOOM_CLIENT_SECRET}
      - REDIS_URL=redis://redis:6379
    depends_on:
      - redis
```